**The overlap check on a rubric**

The overlap check is a review pass over an eval rubric, the set of criteria used to grade outputs from a Claude-powered app. It asks whether any two criteria are scoring the same underlying thing twice. Different wording is no proof that two lines are distinct: "stays brief" and "avoids unnecessary length" read differently but measure one property. The check belongs in the stage where the rubric is proposed, before the grading method is approved.